**Community connector (Connectors Directory)**

Community is the status that Anthropic gives by default when it approves a connector submitted to Claude's Connectors Directory. A connector here is a remote MCP server (an internet-hosted server that provides tools and data to Claude) or an MCP App. The author submits it through the developer portal at claude.ai/directory/manage, Anthropic scans the submission automatically for policy compliance, and the default result is approval as a Community connector. Some submissions are also reviewed by a person. Approval and listing are separate steps, because an approved connector still has to be published from the portal.